**Once I hand Claude Cowork a job, is it a black box until it finishes? I'd hate to wait and then find out it misunderstood me at the start.**

It isn't a black box. While Claude works on a task in Claude Cowork, it walks through what it is doing at each step and surfaces its reasoning so that you can follow along. If you see it heading in the wrong direction, you can jump in mid-task and course-correct, with no need to wait for the end. Watching is your choice, though. You can follow the work as it happens or step away from it.